A contractor named Tomasz has inherited a Windows video tool for a language school. Before changing anything, he needs to know at which moments each participant's picture should appear and disappear.

The Windows Video SDK rendering example in the Zoom plugin for Claude (repository `anthropics/knowledge-work-plugins`) sums up the lifecycle for the Canvas API, which lets the SDK render video directly to an app's window. The app subscribes to its own video in `onSessionJoin`. It subscribes to remote users in `onUserVideoStatusChanged`, and only when `status.isOn == true`. It unsubscribes in `onUserLeave`.

Timing matters for remote users. The example warns against subscribing in `onUserJoin`, because video may not be ready yet and `subscribeWithView` then returns Error 2 (Internal_Error). The first step looks like this, where `m_videoManager` is the example's `VideoCanvasManager` helper:

```cpp
void onSessionJoin() override {
    m_videoManager->SubscribeToSelf();
}
```